To keep each context clean while moving every part of a project forward at the same time, Bedirhan Keskin gave each part its own Claude Code session. There were four: a core app, a 3D game layer, content generation and a voice engine. He did nearly all of the work by speaking, following a "talk, don't type" approach. The result was Medkit, the simulated medical clinic that won the Built with Opus 4.7 hackathon.